**Q: We have an internal REST API and I'm wrapping it in an MCP server for Claude. I assumed the clean approach is one tool per endpoint. Is that right?**

Design the tools around the tasks people ask Claude to do. Give Claude one tool for each task, and let that tool call every API endpoint the task needs.

Take a company API for booking meeting rooms. An employee asks Claude, "Find a room for six people at 10 a.m." Answering that takes the list of rooms and the day's bookings, which come from two different endpoints. If the MCP server exposes one tool per endpoint, Claude needs two tool calls for that single request. A single `find_available_rooms` tool can call both endpoints itself, so Claude finishes the search in one call.